**Q: I'm new to this. If I create a standalone drug record in FHIR, what must I fill in, and how do I say it's a tablet?**

That record is the Medication resource, and the resource examples reference in the `fhir-developer` skill of Anthropic's Claude for Healthcare plugin says the R4 version has no required fields. Its sample uses two code systems. The drug itself goes in `code` with RxNorm, and the tablet is expressed in `form` with SNOMED CT `385055001` (Tablet):

```json
{
  "resourceType": "Medication",
  "id": "123",
  "code": {
    "coding": [{"system": "http://www.nlm.nih.gov/research/umls/rxnorm", "code": "1049502", "display": "Acetaminophen 325 MG"}]
  },
  "form": {
    "coding": [{"system": "http://snomed.info/sct", "code": "385055001", "display": "Tablet"}]
  }
}
```